**Q: Doesn't going "AI-native" mean ripping out Jira, Figma and our change board in favor of markdown files?**

It doesn't. Anthropic's AI-native SDLC playbook (August 2026) says the new process has to fit around what exists. Its examples are work items in Jira, requirements in a tool with regulatory traceability built in, designs in Figma, and change approvals with a change board. These systems are hard to displace because auditors and regulators already accept them and other teams depend on them.

The advice is to name one system as the source of truth for every artifact the process produces, with everything else holding a copy or a link to the original. That choice can differ from one artifact to another.